**Q: Am I right that an Allotrope Simple Model file is basically a header pointing to ontologies, plus the measurements themselves?**

Yes, that matches how the ASM schema overview in the instrument-data-to-allotrope skill (part of Anthropic's bio-research plugin) describes it. The Allotrope Simple Model (ASM), a JSON-based standard for laboratory instrument data, uses a hierarchical document structure with two parts. The first is the manifest, which links to ontologies and schemas. The second is the data, which holds the actual measurements and is organized by technique. In the JSON, the manifest appears under `$asm.manifest`, and the data appears under a key named for the technique, in the form `<technique>-aggregate-document`.